**How to give a self-hosted Managed Agents worker its environment key**

A self-hosted environment in Claude Managed Agents needs a worker: a process of yours that polls Anthropic for work and executes tool calls locally. The SDK helper for this, `EnvironmentWorker`, exists in Python, TypeScript and Go. These steps use Python and a Console-generated key, which does not work on Claude Platform on AWS or on Claude Models on Google Cloud (Anthropic managed).

1. Open the environment's page in the Console and select "Generate environment key". The result starts with `sk-ant-oat01-` and covers the work queue of that one environment.

2. Put the key in a secrets manager and supply it to the worker process as `ANTHROPIC_ENVIRONMENT_KEY`.

3. Authenticate the client with it:

```python
import os
from anthropic import AsyncAnthropic

environment_key = os.environ["ANTHROPIC_ENVIRONMENT_KEY"]
client = AsyncAnthropic(auth_token=environment_key)
```

4. Pass the same value again when you construct `EnvironmentWorker` (from `anthropic.lib.environments`), using `environment_key=`. The key goes in both places. In TypeScript the two names are `authToken` on the client and `environmentKey` on the worker.

5. Plan for rotation. Guarding the key is your responsibility, and Anthropic has no way to fast-revoke one that leaks, so replace it when it is exposed.

You do not need a matching step for the per-session secret when the worker runs tools in its own process. That secret arrives on each claimed work item, and an in-process worker takes it from there. Only the sandbox-per-session pattern asks more of you: there you forward it into the sandbox as `ANTHROPIC_WORK_SECRET`, or hand it over with `work_secret=` (Python), `workSecret` (TypeScript) or `WorkSecret` (Go).